Two groups at an insurer, the long-standing IT department and a new AI team, keep arguing over who does what, and the program manager wants it resolved. Cox Communications and Accenture faced that question first, before building any product. According to the June 29, 2026 Claude case study, they settled the operating model, meaning how execution would run between the traditional IT teams and Cox's new AI Center of Excellence. Katherine Mohrig, who leads the Cox engagement at Accenture, said, "We had to make the operating model concrete, down to almost a task level, across the AI product development life cycle." She contrasted that with a "high level, directional hub-and-spoke" model. For the program manager, the usable detail is that granularity: almost task by task.